A team that wants its Claude API agents, environments, skills, memory stores, deployments, and vaults reviewed like source code can keep each one as a file in its repository. Something then has to turn those files into real resources and update them after edits. On Claude Platform, that job belongs to the CLI command `ant apply`, available when the installed `ant` CLI is at least version 1.30.0.